**`Couldn’t access this folder` on a macOS remote machine in Claude Desktop**

`Couldn’t access this folder`, or `Couldn’t open this path` when you browse for a folder, can appear in a Claude Desktop SSH session whose remote machine runs macOS. macOS can keep SSH logins out of folders under `~/Desktop`, `~/Documents` and `~/Downloads`. Move the project to another folder in your home directory. Alternatively, an administrator of that Mac can turn on **Allow full disk access for remote users** under **System Settings > General > Sharing > Remote Login**. That setting gives every remote user full access to the disk on that Mac.